**Q: I run brand protection and I'm a little nervous about handing demand letters to a tool. If I ask Anthropic's IP Counsel Plugin for a cease-and-desist, what happens to the letter after it's written?**

It waits for a person. The `/ip-legal:cease-desist` skill in the IP Counsel Plugin from Anthropic's claude-for-legal repository will not send anything itself. It drafts the cease-and-desist (C&D) letter, surfaces the entry from your approval matrix, and then waits for the approver. The approval matrix is one of the things the plugin asks about during its first-run interview.

The plugin's README explains the caution directly: "Sending a C&D starts a fight." Like every output of the plugin, the letter is a draft for attorney review.